The `messages` array of a follow-up Claude Messages API request is built in a fixed order. It opens with the earlier turns. Next comes the `content` of the previous response, added as an `assistant` message with no changes. The new `user` message goes last. All of this is sent again on every turn because the API is stateless by default. The exception is message threads, a beta feature, where later requests send only new messages.